The knowledge-synthesis skill belongs to the enterprise-search plugin in Anthropic's GitHub repository anthropics/knowledge-work-plugins, where it is defined in `enterprise-search/skills/knowledge-synthesis/SKILL.md`. It takes search results gathered from multiple sources and combines them into coherent, deduplicated answers with source attribution. The skill also scores confidence according to freshness and authority, and it summarizes large result sets. Its frontmatter includes these lines:

```
name: knowledge-synthesis
user-invocable: false
```